# Timeline of a first session with the Zoom MCP connector

This illustrative sequence follows a developer who has just installed the partner-built Zoom plugin for Claude from Anthropic's knowledge-work-plugins repository and is working from its `zoom-mcp` skill.

**At the start.** The first tool call fails with `401 Unauthorized`. In the skill's error reference, that code points to a bearer token that is absent or was refused at the endpoint.

**The repair.** The developer sets `ZOOM_MCP_ACCESS_TOKEN`, then restarts Claude. Re-enabling the plugin is the other option that the skill gives.

```bash
export ZOOM_MCP_ACCESS_TOKEN="your_zoom_user_oauth_access_token"
```

**Next, a content search.** The skill's search workflow begins with `search_meetings`, supplied with a query and a date range.

```text
search_meetings
  q: "Q4 planning discussion"
  from: "2026-03-01"
  to: "2026-03-06"
```

**Then the assets.** One of the returned meetings is chosen, and its ID or UUID goes to `get_meeting_assets`. That tool requires `meetingId` and works under the OAuth scope `meeting:read:assets`.

```text
get_meeting_assets  meetingId: "MEETING_ID_OR_UUID"
```

**Last, the recording.** Recording resources have their own workflow. It opens with `recordings_list` for `userId: "me"` over a `from` and `to` range, continues with the choice of a recording target, and ends with `get_recording_resource`, whose `meetingId` holds the meeting UUID or recording ID.

```text
recordings_list
  userId: "me"
  from: "2026-03-01"
  to: "2026-03-06"
→ choose a recording target
→ get_recording_resource  meetingId: "MEETING_UUID_OR_RECORDING_ID"
```